A university lecturer is preparing an introductory machine learning course. He wants students to see how the ideas connect, and he also has a draft handout to go through, accepting some points and turning down others.

The Playground plugin in the Claude marketplace has a built-in template for each task. The plugin generates playgrounds, which are interactive explorers contained in one HTML file. Its Concept Map template is for knowledge mapping and educational tools, which fits the overview of ideas. Its Document Critique template is for review workflows with approve/reject actions, which fits the handout.

To start, he invokes the skill with `/playground` and says what he wants to explore. One of the example prompts in the plugin's listing matches his course:

```
/playground make an interactive concept map for machine learning fundamentals
```